Before any code can create a Claude Managed Agents (beta) session through an SDK, the project needs the Anthropic client package for its language. A TypeScript project gets it from npm under a scoped name, a Go project pulls a versioned module path, and C#, Ruby and Python projects ask for the package by Anthropic's name.

```bash
# TypeScript
npm install @anthropic-ai/sdk
# Go
go get github.com/anthropics/anthropic-sdk-go/v2
# C#
dotnet add package Anthropic
# Ruby
bundle add anthropic
# Python
pip install anthropic
```

Run only the line that matches the project's language.